**The `untested` flag**

`untested` is a boolean in `patches.json`, the fix job's working record in the Claude Security plugin for Claude Code. Every unit with status `patch_written` must set it to true or false. It is `true` when no test in the project's own suite exercises the patched code. An ad-hoc harness built by the verifier, the agent that checks the fix, does not count as such a test.

```json
"untested": false
```